Two colleagues at a fitness startup bring different jobs to Claude. Amara has an investor meeting and must end up with a PowerPoint file. Felix is sketching a sign-up flow for the mobile app and wants to adjust the pieces himself.

Each needs a different artifact template, the starting point a user picks when creating an artifact in Claude. Amara should choose Slides, which starts a deck she can present, restyle with a design system, and export to PowerPoint. Felix should choose Design, which lays out screens, flows, and graphics as artboards he can edit by hand.

An admin enables both under Templates in Organization settings > Artifacts. They are on by default on Team plans, and on Enterprise plans they turn on by default on October 15, 2026.